**Q: I always heard Claude Managed Agents was exclusive to Anthropic's own API. Still the case?**

It isn't exclusive. Claude Managed Agents is available in beta on four platforms: the Claude API, Amazon Bedrock, Claude Platform on AWS, and Claude Models on Google Cloud (Anthropic managed). The status is beta on every one of them. Availability does not mean identical behavior, though. On the three platforms other than the Claude API, some features and some session behavior differ from what the Claude API provides. Before relying on a particular capability there, check the differences documented for the platform you plan to use.